Reconciliation before the first run guards a Claude Managed Agents session against gaps it would otherwise discover mid-run. A session with a clear ask but a missing tool, credential, data mount or piece of context flails and gives up. Before creating the session, confirm three things:

- Every action in the task maps to a configured tool or MCP server.
- Every MCP server has a vault credential.
- Every referenced file or host is mounted or reachable.